**`workflow_run.status_running` as confirmation of a resume**

`workflow_run.status_running` confirms that a budget-paused dynamic workflow run in Claude Managed Agents (beta) has resumed. After you raise or remove the session budget, each such run sends it, including a run with no thread at work. The session then reports `running`, unless a call waits on your client. There is one other outcome: when the session showed `budget_reached` but no run, thread or unread ending notice paused at the budget still waits, nothing starts and a new `session.status_idle` arrives without `budget_reached`. A notice held by your interrupt doesn't count as waiting.